**What decides how Claude Desktop authenticates for inference under PKCE bootstrap**

An organization might send Claude Desktop's inference through Amazon Bedrock, Microsoft Foundry, Google Cloud's Agent Platform, Claude Platform on AWS, Claude Models on Google Cloud (Anthropic managed), or a gateway with SSO. Whichever of these the bootstrap server's response provisions determines the inference authentication. The sign-in that users complete to fetch their configuration is a separate matter when the bootstrap server is set up in the mode called separate identity provider (PKCE), where users sign in through an existing OIDC provider and inference authentication stays independent of it.